# How to show live hook output in a TypeScript Agent SDK app

Claude Code reports hook activity to the TypeScript Agent SDK message stream through three message types: `SDKHookStartedMessage`, `SDKHookProgressMessage` and `SDKHookResponseMessage`. These steps display a hook while it runs.

**1. Catch the start.** A message with `type: "system"` and `subtype: "hook_started"` marks the moment a hook begins executing. It identifies the hook with `hook_id`, `hook_name` and `hook_event`.

**2. Print progress.** While the hook runs, messages with subtype `hook_progress` repeat those three identifying fields and add the strings `stdout`, `stderr` and `output`.

```typescript
import { query } from "@anthropic-ai/claude-agent-sdk";

for await (const message of query({ prompt: "Hello" })) {
  if (message.type !== "system") continue;
  if (message.subtype === "hook_started") {
    console.log(`${message.hook_event}: ${message.hook_name} started`);
  } else if (message.subtype === "hook_progress") {
    console.log(message.hook_id, message.stdout, message.stderr);
  }
}
```

**3. Expect output during startup.** All three hook messages reach the stream immediately. That includes the period when a `SessionStart` or `Setup` hook is still running as the session starts.

**4. Iterate if you use `startup()`.** A session begun with `startup()` hands over these messages once the app calls `.query()` and iterates the result.

**5. Check the version if output comes all at once.** Claude Code v2.1.169 through v2.1.203 held the started, progress and response messages until a `SessionStart` or `Setup` hook had completed and then sent them as a single batch. Live delivery was restored in v2.1.204. The SDK version tracks the Claude Code version it bundles, so an SDK release with patch number 204 or later includes the restored behavior.